**What should I log to prove prompt caching is working? Anthropic Ruby SDK, `messages.create`.**

Log two fields from the response's `usage` object: `message.usage.cache_creation_input_tokens` and `message.usage.cache_read_input_tokens`. Those are the values that the Anthropic Ruby SDK gives you for verifying prompt cache hits on the Claude API. The first reports input tokens for cache creation, and the second reports input tokens read from the cache, which is where a hit appears. Both arrive on the message object that `client.messages.create` returns, so print them after each call that carries `cache_control`:

```ruby
puts "created: #{message.usage.cache_creation_input_tokens}"
puts "read: #{message.usage.cache_read_input_tokens}"
```